**Link** and **Add organization** are the two controls that bring a GitHub organization into Claude Tag on the **Organization settings > Git providers** page. **Link** sits next to a row that reads **Not linked** and links that organization. **Add organization**, beside the **GitHub** heading, is for an organization that isn't listed at all. It leads to the Claude GitHub App install on github.com, and you return to the page with the organization's row showing **Connected**.